Delete and archive are distinct operations on a Claude Managed Agents (beta) environment, the reusable configuration template from which session containers are started. Delete is `DELETE /v1/environments/{id}` and returns status 204. Archive is `POST /v1/environments/{id}/archive`. It leaves the environment in place as read-only, so existing sessions continue and new sessions cannot reference it. The API offers no unarchive operation, which makes archiving permanent.